In Anthropic's ip-legal plugin, the freedom-to-operate skill `fto-triage` has Claude record a fixed set of details for each relevant patent found or supplied. The list covers the patent number (with application number if different) and jurisdiction, title, assignee and inventors, priority and issue dates, expiration date, maintenance fee or in-force status, and counts of independent and dependent claims. It also includes the independent claims as issued plus relevant amended claims from post-grant proceedings; related proceedings (inter partes reviews, post-grant reviews, reexaminations, litigation history, PTAB outcomes); and file wrapper highlights such as prosecution disclaimers, narrowing amendments and statements about scope.